**Decision guide: buy usage credits yourself, or contact Anthropic about the Claude API?**

A team with a Claude Console organization can fund its account directly, and for certain needs it should get in touch with Anthropic. Use the questions below to find out which applies to you.

**Do you want to put the Claude API into a commercial application?**
Buy usage credits. Adding credits to the organization's balance is the condition for using the Claude API and Workbench, and after the purchase the API is ready for commercial use in your application.

**Does paying in advance suit your organization?**
Then usage credits fit. They are prepaid, meaning that you purchase them before you use the API.

**Do you need to be invoiced each month?**
Contact Anthropic for further information about monthly invoicing.

**Do you need rate limits set for your particular case?**
Custom rate limits are also a matter to raise with Anthropic.

**Do you want hands-on support?**
This is the third need for which you should contact Anthropic.

| Need | Action |
|---|---|
| Use the Claude API | Add usage credits to the organization's balance |
| Use Workbench | Add usage credits to the organization's balance |
| Use the API in a commercial application | Purchase usage credits first |
| Custom rate limits | Contact Anthropic |
| Monthly invoicing | Contact Anthropic |
| Hands-on support | Contact Anthropic |